Two bug reports land together for a civil-engineering firm's activity portal. One says that brand-new cloud sessions show as "removed" for a while. The other says that a specification file shows as "removed" although its author saved it an hour ago. The portal labels every 404 from Claude's Compliance API as a deletion.

Both cases come from timing. A remote session, one that runs in the cloud, has no transcript while it is `pending` and still being provisioned. Its messages endpoint returns 404 until the session starts, so the portal should show it as waiting and ask again later.

For a file in the new projects experience, an ID from before the file's last save usually returns 404 while the file remains. The portal's stored ID is out of date, and the file should not be marked as deleted on that evidence.